**A letter to a team whose MCP server is reached through our Claude Enterprise tunnel**

Your server is now reachable from Claude through an MCP tunnel, which links Anthropic to a proxy inside our network. Here is what that means for you.

Our organization answers for all content and traffic passing through the tunnel, so please turn on OAuth and require it. The tunnel doesn't authenticate to your server, and Claude can call a route on behalf of any member. If only some members should use your server, restrict access on the server itself. Also trim your tool list to what the server's purpose requires.

You may wonder what Anthropic covers. It is responsible for restricting tunnel access so that only Anthropic can send requests, and for directing Claude's requests only to tunnels we own. A system between Anthropic and the proxy can still send its own requests despite the restriction. Inside our network, limiting who can reach the proxy and your server is our job, and it matters because the proxy doesn't authenticate its caller.

The tunnel has two credentials called the connect token and the setup token. We hold both under our secrets-management controls, and we replace the connect token in time. If you see anything suggesting a compromise, tell us at once, since notifying our Anthropic account team is one of our duties.

You asked which encryption key covers your server's MCP requests and responses. They follow the key coverage of whichever Claude product sends them, so the answer depends on that product.